**One mistyped permission name**

A school district's IT coordinator, Tomás, edited the list of Microsoft permissions in his Claude Desktop on 3P managed configuration late one afternoon. The next morning, teachers reported that the Microsoft 365 option had vanished from the app's settings.

The entry he changed configures the local Microsoft 365 connector, the server that Claude Desktop runs on each user's device to reach Microsoft Graph. Its `scope` field lists permission names. If that field contains a scope name that the app doesn't recognize, Claude Desktop rejects the whole entry during configuration parsing, and the connector is missing from settings.

To confirm, Tomás checks `main.log` in the Claude Desktop logs directory (`%LOCALAPPDATA%\Claude-3p\logs\` on the district's Windows machines) for a line naming the dropped entry. He then reviews each name in `scope` and corrects the unrecognized one.